Claude, Anthropic's AI assistant, can adapt to a person's learning style and pace, whether that person is picking up a new skill, exploring an unfamiliar domain or working through a complex challenge. A learner can also ask Claude to guide their reasoning process rather than provide answers. Working this way helps develop critical thinking skills.